A continuous improvement engineer sees that a line ran at 68% yesterday and cannot tell whether to praise the crew or start asking questions. The number alone does not say.

The `daily-production-report` skill in Anthropic's Claude for Manufacturing plugin takes the position that "Trend beats snapshot". Its example uses OEE, the measure that the report always splits into availability, performance and quality: a 68% OEE that was 61% last week is a different conversation from one that was 74%. The first line is climbing and the second is slipping. For that reason the report includes week-over-week movers, each with last week's value, this week's and the change.

The skill also warns that a movers section showing only OEE has missed the number the plant manager looks at first. It therefore compares output against plan, downtime minutes and scrap dollars as well.